Bun's migration from Zig to Rust, which Bun co-founder Jarred Sumner carried out with Claude Code, was in production as of Anthropic's article of July 16, 2026. Anthropic noted that every migration has tradeoffs and gave one for this port: about 4% of the Rust code sat inside "unsafe" blocks. These were mostly single-line pointer operations at C/C++ boundaries.